**Choosing your own activation percentage for tool search**

Suppose a Claude Agent SDK agent should start discovering tools on demand when deferrable tool definitions take up 5% of the context window, earlier than the 10% threshold that plain `auto` uses. The threshold is adjustable, and smaller percentages make tool search switch on earlier. Write the percentage after a colon in the `ENABLE_TOOL_SEARCH` environment variable: the general form is `auto:N`, and the 5% case is `auto:5`.